# Worked example: a Monday Slack summary in the new Claude experience

Priya has a Max plan and wants a weekly digest of her team's Slack channels. Her message box no longer shows "Chat" and "Cowork" options, which tells her she has the new Claude experience, where chat and Claude Cowork are combined. It is rolling out to Pro, Max, and Ultra; a colleague on a Team or Enterprise plan would have it where **Chat and Cowork unified** is turned on.

Because any conversation can create a scheduled task in this experience, she types into the one already open:

> Every Monday at 9 AM, summarize last week's messages in my team's Slack channels.

She answers Claude's questions, reviews the task name, schedule, and instructions it proposes, and clicks "Schedule." Claude stores the prompt as the task's instructions and runs them at the chosen cadence. The task runs as its own Cowork session, and she reads the summary when it is ready, as she would any task's output.

One setting deserves a look. If she has marked a Slack connector tool as "Always ask," the Monday run may wait for her answer or finish without that tool.

The same conversational approach covers other common uses: a daily briefing on the last 24 hours of email, calendar events, or Slack messages; a weekly report drawn from Google Drive, spreadsheets, or connected tools; regular research on competitors, topics, or industry news; periodic cleanup of a designated folder; or standup and status updates from project management tools.